**Q: We've run Claude in production for a while, across direct calls, batch jobs and Managed Agents. I assumed the feature where a tool reports back later is fully released everywhere. Correct?**

Not everywhere. Async tools, which let an app tell Claude that a tool is still running and send the result later, have a different status depending on where you use them. On the Messages API they are generally available. On Claude Managed Agents they are in public beta. In both places they require Claude Opus 4.8 or a newer model.

Your batch jobs are excluded, because async tools aren't available in batch requests. Anthropic also says that some organizations and platforms don't have access to them.